`find-my-buyer` (Find My Buyer) is the skill in the Leadfeeder plugin for Claude that identifies the best 1–5 contacts to reach out to at a named company. It ranks those contacts by Buyer Persona fit and by visit identification. The skill also adds a buying-committee coverage read, a view showing which departments at the company are covered.